A dynamic workflow run in Claude Managed Agents (beta) can fail for several reasons, each with its own code. Outliving the run's lifetime gives `timeout_error`, and exceeding the run's thread limit gives `thread_limit_error`. A failure of the workflow gives `program_error`. Three cases share `unknown_error`: the server being unable to continue, a breach of one of the server's further workflow limits, and the session terminating on an unrecoverable error. Codes added later still arrive with `result.type` set to `"error"`, so a client can count them as generic failures. The code is read from `result.error.type` on `workflow_run.status_ended`.